An agent that answers product questions might need to search only a vendor's site, see results for one region and avoid oversized pages. In the Claude Managed Agents beta, `allowed_domains` or `blocked_domains` handles the site limits, `user_location` handles the region and `max_content_tokens` caps what is fetched. Switching `web_search` or `web_fetch` off altogether is done with `enabled`. All of these go on the toolset's `configs` entry. Check the environment too, because under `limited` networking `allowed_hosts` governs these tools as well.